**Zoom Team Chat API: auth model and send endpoint**

The Zoom Team Chat API is the user-level option for Team Chat integrations. According to the team-chat skill in the partner-built Zoom plugin for Claude, it is used with User OAuth (authorization code) when messages or actions should appear as a user. The skill gives this as the typical endpoint for sending a message as the user:

```
POST /v2/chat/users/me/messages
```